For a crossword publisher, a developer is assembling a Linux image in which Claude will lay out puzzle grids in a graphical editor. She knows which editor she wants but not what should draw the screen around it.

The sandbox for Claude's computer use tool (`computer_toolset_20260801`) has a graphical side built from three Linux components. Xvfb supplies a virtual X11 display server, which renders the desktop. Mutter is the window manager, and Tint2 is the panel. Mutter and Tint2 make up a lightweight desktop environment that gives Claude a consistent graphical interface.

Claude receives what this display renders as screenshots and controls it through mouse and keyboard actions, using member tools such as `screenshot`, `left_click` and `type`. Her application captures the images and performs the actions, because Claude has no direct connection to the display.